**Why channel instructions go unused in a cross-workspace Grid channel**

Claude answers, but without the instructions, memory or bundles configured on the channel or on a workspace, and some replies come with a thread notice describing the limits. This pattern shows up when a Slack channel spans multiple Enterprise Grid workspaces that are all connected to the same Claude organization, with **Respond in all channels** turned on. A refusal is also possible, since the guest check comes first while guest access stays at **Restrict**, the default. In these channels Claude Tag draws solely on the organization's **Slack** page under **Claude's access > Channels**.